After a demo that returned made-up delivery times from fixed strings, a courier company's engineer has to connect Claude to the real system. The application already contains a working `getParcelStatus` function, and he would rather reuse it than build something parallel. That is how tools are meant to work in real applications built on the Claude API: they wrap functions that already exist instead of returning hardcoded data. With the tool runner in the Claude TypeScript SDK (beta), each existing function gets a short tool definition with its own schema in Zod, a TypeScript data validation library. The `betaZodTool()` helper needs Zod 3.25.0 or later.

```typescript
import { betaZodTool } from "@anthropic-ai/sdk/helpers/beta/zod";
import { z } from "zod";

const parcelTool = betaZodTool({
  name: "get_parcel_status",
  description: "Get the current delivery status of a parcel by tracking number.",
  inputSchema: z.object({
    tracking: z.string().describe("The parcel's tracking number"),
  }),
  run: async ({ tracking }) => getParcelStatus(tracking),
});
```